The `oidc` block of `gateway.yaml` configures which identity provider (IdP) signs users in to Claude apps gateway. The Google Cloud example deployment fills it in for Google Workspace, but the gateway works with any IdP that complies with OpenID Connect (OIDC). Switching providers changes this block alone. An excerpt with the Google Workspace values looks like this:

```yaml
oidc:
  issuer: https://accounts.google.com
  client_id: <your-oauth-client-id>
  client_secret: ${OIDC_CLIENT_SECRET}
  allowed_email_domains: [example.com]
```